**Separating working from verdict in a moving-van planner**

A moving company's dispatcher wants to know whether a household fits in one van. The developer plans to log the reasoning from Claude Haiku 4.5 and show only the verdict, and has been splitting the reply text on blank lines to tell them apart.

Extended thinking returns the two as different block types in `content`. With the Python SDK:

```python
client = anthropic.Anthropic()

response = client.messages.create(
    model="claude-haiku-4-5",
    max_tokens=16000,
    thinking={"type": "enabled", "budget_tokens": 10000},
    messages=[{"role": "user", "content": inventory}],
)

for block in response.content:
    match block.type:
        case "thinking":
            print(f"Log: {block.thinking}\n")
        case "text":
            print(f"Verdict: {block.text}")
```

A `"thinking"` block is read through `block.thinking` and a `"text"` block through `block.text`. The 10,000-token budget sits below `max_tokens`, as required. This Messages API setting is deprecated, and Claude 4.7 and later models reject it with a 400 error.